**Q: I'm new to Claude Desktop and chose Always allow too quickly for an MCP tool while working on a remote machine over SSH. How do I take that back?**

Open **Settings > Code** and look under **Allowed connector tools for SSH**. In Claude Desktop on 3P, that is where a user removes the saved **Always allow** approvals for tools of managed MCP servers, the servers an administrator lists in the `managedMcpServers` key.

These saved approvals exist in Claude Desktop 20.10192.0 or later, where the app keeps them for later Code sessions on the same SSH host if the connection uses the device's OpenSSH client. If you connected through the app's built-in SSH client, your approval lasted only for that session.